To pick out agent configurations where extra spending buys a higher score, average each one's passes and its cost per 10,000 tasks across trials, sort by cost ascending, and keep only those that raise the running best. In this Python loop, `c` is mean cost and `m` is mean passes:

```python
best = -1
for p in sorted(pts, key=lambda p: p["c"]):
    p["front"], best = p["m"] > best, max(best, p["m"])
```

A costlier configuration that merely ties is excluded. The points kept form the Pareto frontier in "Cost Optimization on the Claude API," a Claude Cookbook guide from August 9, 2026.